`claude plugin init` and `claude plugin tag` are two Claude Code commands that refuse reserved plugin names. A reserved name is one that passes as one of Anthropic's own plugins, such as `official-claude-tools` or anything starting with `claude-`, and for which `claude plugin validate` reports the error `Plugin name "<name>" is reserved: it passes as one of Anthropic's own`. The refusal doesn't extend to installation or loading: Claude Code still installs and loads a plugin that carries such a name.